`include_inherited` is a query parameter on every Claude Tag API `GET` request that returns channels or workspaces. The Java and PHP SDKs call it `includeInherited`, and C# and Go call it `IncludeInherited`. With the default, `false`, the `settings` object holds what the channel or workspace itself stores, with `null` for each setting it doesn't store. With `true`, `settings` holds the values that apply after inheritance, so `enabled` and `guest_policy` are never `null`. The Claude Tag API is in beta for Claude Enterprise organizations only.